**Fastest config in my Claude API latency tests is also the priciest. Just report that one?**

Report it, but never by itself. Opening with the paid lever, meaning the change that buys speed with extra money, is a known pitfall in Claude API latency optimization. When a faster, dearer configuration appears alone, readers can't see how much the other changes contributed.

Show two results side by side: the best configuration at no more than today's cost, and the best within your cost limit. Give each its seconds, quality, cost per task and number of runs. The first result shows what you gain with no money added, and the gap between the two shows what the extra dollars buy. If one configuration wins both, say that.